**Giving a managed agent only the built-in tools it needs**

An agent on Claude Managed Agents (beta header `managed-agents-2026-04-01`) that uses the agent toolset without narrowing it can run shell commands (`bash`), modify sandbox files (`write`, `edit`), inspect them (`read`, `glob`, `grep`) and reach the web via Anthropic's servers (`web_fetch`, `web_search`). All eight start switched on. Most jobs call for fewer, so the recommended setup turns everything off and lists the exceptions. On the `agent_toolset_20260401` entry, that means `default_config.enabled` set to `false`, with one item in `configs` for each tool the agent should keep.